**Use the internet while making files**, called **Allow network egress** in some accounts, has to be turned on in **Settings > Capabilities** after you save the addresses of a Claude Science package mirror, your organization's own package source. If allowed sites are set to **None**, also add the mirror's host. On Team and Enterprise plans, an Owner does this in **Organization settings > Capabilities**. The last setup step is restarting the Claude desktop app on each computer.